**`CMA_LIMITS__MAX_EVENT_READ_BYTES`**

This environment variable corresponds to the setting `limits.max_event_read_bytes` on a self-hosted Claude Managed Agents server. The value is a ceiling, in bytes, on how much of a single thread's events the server reads into memory. A turn that reads a thread above the ceiling ends the session. The default, `0`, does not remove the limit: the server derives it from the container's memory limit instead. To see the number actually in force, look for the `event read limit` line in the startup log.